**Q: I never ran `pip install` on my machine, so how does the demo server in Claude's MCP tunnels quickstart get the `mcp` package?**

The container installs it as part of its start command. In the Docker Compose file for MCP tunnels (research preview on Claude Platform), the sample server is the `hello-mcp` service:

```yaml
hello-mcp:
  image: python:3.13-slim
  working_dir: /app
  volumes:
    - ./hello_server.py:/app/hello_server.py:ro
  command: sh -c "pip install --quiet mcp && python hello_server.py"
  restart: unless-stopped
```

It runs on the `python:3.13-slim` image with `/app` as the working directory. Your local `hello_server.py` is mounted read-only at `/app/hello_server.py`. The shell command installs `mcp` quietly and then launches the script with Python.